Step 4 of the clinical-trial-protocol skill in Anthropic's anthropics/life-sciences repository is the operations and statistics subskill, and its notes state two working properties. First, its sample size calculation is interactive and requires input from the user. Second, its output stays within token limits because it focuses on Sections 8-11 of the protocol only.